**Pause, Stop and session leave compared**

Three events interrupt or end the viewing of a remote screen share in the Zoom Video SDK on Windows. The `ScreenShareManager` C++ example in the partner-built Zoom plugin treats each differently. In that class, a canvas subscription tells the SDK to render a share into the window `mainShareWindow_`, and a list called `activeSubscriptions_` records the shares being tracked.

| Event | Canvas subscription | Tracked list | Window |
|---|---|---|---|
| `ZoomVideoSDKShareStatus_Pause` | Remains active | Unchanged | Optional "Share Paused" overlay |
| `ZoomVideoSDKShareStatus_Stop` | Unsubscribed if it was subscribed | That entry removed | `InvalidateRect` called |
| `onSessionLeave()` | Every subscribed canvas unsubscribed | Cleared | No call in the example |

A pause requires the least work. The example states that the canvas subscription survives it, so the app has no need to unsubscribe, and showing an overlay is a matter of choice.

Stopping affects a single share. The handler calls `unSubscribeWithView(mainShareWindow_)` on that share action's canvas when the share is subscribed, removes its record, and then calls `InvalidateRect(mainShareWindow_, NULL, TRUE)` in order to clear the window or show a placeholder.

Leaving the session affects every share at once. `onSessionLeave()` calls this method:

```cpp
void CleanupAllShares() {
    for (auto& sub : activeSubscriptions_) {
        if (sub.isSubscribed && sub.action) {
            IZoomVideoSDKCanvas* canvas = sub.action->getShareCanvas();
            if (canvas) {
                canvas->unSubscribeWithView(mainShareWindow_);
            }
        }
    }
    activeSubscriptions_.clear();
}
```

Each subscribed share is detached from the window first, and the list is emptied only after the loop finishes.